`chronograph-tvpi-attribution-by-company` is included in Chronograph GP, a Claude marketplace plugin for private capital general partner teams. It decomposes a fund's total value / TVPI (total value to paid-in capital) into the contribution of each company and splits realized from unrealized. It also ranks the top contributors and detractors. The analysis uses Chronograph investment metrics.